Organization-wide session listing in the Compliance API has no prerequisite. The session endpoints, available to Claude Enterprise organizations, use the same Compliance Access Key and the same `read:compliance_user_data` scope as the chat, file, and project endpoints. An organization already calling those endpoints needs no new key, scope, setting, or client update. Extra preparation applies only to filtering the remote (cloud) session list by user, which requires user IDs from List organization users.